A developer is automating an old library catalog website with `claude-haiku-5-5`. He special-cases blank pages by returning "nothing found", and he makes every click return the word "done" so the result is never silent.

The beta browser toolset in Anthropic's Python and TypeScript SDKs handles both cases for a driver that subclasses `BetaAbstractBrowserToolset20260801`.

The members `read_page`, `get_page_text`, `find`, `read_console`, `read_network` and `javascript_exec` return a string. Claude reads that string as is, or reads `(empty)` when the string is empty, so his placeholder can go.

Action members such as `left_click` return nothing or one line of text. Claude reads a short confirmation, such as `Clicked.`, and then the returned line in a text block of its own. Returning nothing from a click is enough, and he can save the optional line for something useful, such as noting that a results panel opened.